**Q: We run an MCP server, and plenty of our users are on old clients. If we adopt the new HTTP routing headers, do we have to lock those people out?**

Not necessarily. Under SEP-2243, the Model Context Protocol proposal for Streamable HTTP headers (created 2026-02-04, status Final), the answer depends on the negotiated protocol version.

A server implementing the new version MUST reject requests that lack the required standard headers: `Mcp-Method`, plus `Mcp-Name` for `tools/call`, `resources/read` and `prompts/get`. The SEP's conformance tests expect HTTP 400 with error code `-32001` when `Mcp-Method` is missing. When an older protocol version is negotiated, the server MAY accept requests without the headers. That allowance is optional, so supporting older clients is your choice.